**Enterprise Frontier Safeguards and the term "ZDR"**

EFS ZDR stands for the zero data retention arrangement under Enterprise Frontier Safeguards, a Claude API offering that is in beta and still rolling out. Its arrival means that Anthropic has two arrangements with ZDR in the name, the other being legacy zero data retention (Legacy ZDR). During the rollout, Anthropic's documentation uses plain "ZDR" to mean Legacy ZDR everywhere outside the Enterprise Frontier Safeguards guide.